**Separate Claude API rate limits for `inference_geo: "us"` vs `"global"`?**

No, there's a single pool. Claude API rate limits are shared across every value of `inference_geo`. A request sent with `inference_geo: "us"` and another sent with `inference_geo: "global"` both draw down the same allowance, so dividing your traffic between the two values adds no capacity. When planning load, count both kinds of request together against your limits.

In SDK code the name changes with the language. Java and PHP use `inferenceGeo`, while C# and Go use `InferenceGeo`.